Completing a task of several steps, and taking action across a company's connected apps, is a job that Glean assigns to agents. Glean's Claude Marketplace listing says these agents combine two inputs: Claude's reasoning and the company context that Glean connects. Organizations have the choice of using existing agents or building their own, and in both cases they are called Glean Agents.